**`document`, `image` and `container_upload` blocks with the Files API**

`document`, `image` and `container_upload` are the three Messages API block types that can point to an uploaded file. Each refers to the file by its `file_id`, the unique identifier returned at upload, in place of the content itself. The Files API is available on every model, and referencing a `file_id` is supported on all models that support the given file type. The file's type must match the block, or the request returns a 400 error.